**Working with the memories in a Claude Managed Agents memory store**

An application that keeps memories in a Claude Managed Agents memory store may need to add one, see which ones exist, read one, change one or remove one. Those five needs match five operations, named create, list, retrieve, update and delete. All five share the path prefix `/v1/memory_stores/{memory_store_id}/memories`, so each request names the store it acts on. Together they make up the beta Memories API.